**Why use `allowed_domains` with Claude's web search tool**

`allowed_domains`, a field in the schema of Claude's built-in web search tool, is particularly useful when answers should rest on authoritative sources. It ensures that Claude searches only the trusted domains listed. In the Claude Academy course "Claude with Google Cloud's Vertex AI", the Python example names a government health site, which keeps out random fitness blogs whose information may be unreliable:

```python
web_search_schema = {
    "type": "web_search_20250305",
    "name": "web_search",
    "max_uses": 5,
    "allowed_domains": ["nih.gov"]
}
```